`The account linked to this API key does not have permission for this endpoint.` is an example of the message on a 403 `permission_error` from the Claude API. It means that the owner of the Developer API key has a role in the workspace named by `anthropic-workspace-id`, but the role doesn't allow the request. Workspace User and Workspace Billing are two roles that can't send Messages requests, for instance.